`getCallHistory` in the Zoom plugin's Phone API Service Pattern example (Anthropic's knowledge-work-plugins repository) returns each Zoom Phone call history row as an object with three properties. `callHistoryUuid` holds `row.call_history_uuid`, or `row.id` when that is absent. `callId` is copied from `row.call_id`, and `raw` keeps the original row untouched.

```javascript
return (data.call_history || data.call_logs || []).map((row) => ({
  callHistoryUuid: row.call_history_uuid || row.id,
  callId: row.call_id,
  raw: row,
}));
```